Picking a Claude model in an app built on Apple's Foundation Models framework can be as short as naming a constant compiled into the Swift package, with `auth` holding the credential:

```swift
ClaudeLanguageModel(name: .opus5_5, auth: auth)
```

An ID that lacks such a constant is still usable: you construct the identifier yourself and declare the model's capabilities explicitly. In both cases, what goes into `name:` is a `ClaudeModel`, the model identifier type of Claude for Foundation Models (beta).